**Six checks before a document is done**

Three of the checks concern appearance: where the logo sits and how large it is, whether colors match the palette exactly, and whether fonts stay consistent. The other three concern content: freedom from typos and grammatical errors, accurate presentation of data, and a professional tone. Claude is told to verify all six before finalizing any document under the quality standards of `applying-brand-guidelines`, an example skill in Anthropic's claude-cookbooks repository.